# Giving Claude Code Input in the Code Tab of Claude Desktop

Claude Code appears in the Claude Desktop app as the **Code** tab, where each conversation is called a session. Besides typed text, the prompt box accepts file references, attachments, suggested prompts, and speech.

**File references.** Typing `@` and then a filename puts that file into the conversation context, which is called an @mention. In a cloud session, the `@` list can show files only once the first message has gone out, so if the list is empty, send the opening message without the file and mention the file in the second one.

**Attachments.** Images, PDFs, and other files come in through the **+** button beside the prompt box or by dragging them onto the prompt. Bug screenshots, design mockups, and reference documents are typical uses. A WSL session whose **+** menu reads **Add image** rather than **Add files or photos** takes images only, and any other file from that session's folder has to be @mentioned.

**Suggested prompts.** After a reply, gray text proposing a next prompt can appear in the empty box. **Tab** or **Right arrow** moves it into the box, where it can be edited, and **Enter** then sends it. Pressing **Enter** on a suggestion that hasn't been accepted does not send it. To write something else, begin typing.

**Speech.** When the prompt box shows the **Talk to Claude** button, drawn as five vertical bars with the tallest in the middle, clicking it opens a voice call (public beta on Pro, Max, Ultra, and Team plans). Claude replies aloud and relays your requests to the session. Permission prompts and plan approvals are still answered on screen, and **End call** hangs up.